**Q: My MCP server asks for confirmation before deleting a record. If the person just closes the prompt without explicitly refusing, I figure I can go ahead, since they asked for the deletion in the first place. Right?**

No, leave the record alone. With elicitation in the Model Context Protocol (MCP), the feature through which a server requests input from the user while it processes a request, the server should not carry out the action in any of three cases: the user declines, the user cancels, or the user answers no.

Closing the prompt without making a choice is the `cancel` action, and an explicit refusal is `decline`. The third case is easy to miss: a response can have the action `accept` while the submitted content says no, such as a confirmation boolean set to `false`. Check the content as well as the action.